A product manager for an interactive-fiction engine asks whether paying through AWS means falling behind: will each fresh Claude capability need a separate AWS rollout, and can the team still test pre-release ones?

Claude Platform on AWS uses Claude API endpoints directly, and Anthropic operates both it and the first-party Claude API. Because of that, most new features and beta headers become available on it without a separate integration step. This differs from Amazon Bedrock, where AWS operates the stack and feature availability follows the Bedrock release schedule.

To access a beta feature, the engine passes the standard `anthropic-beta` header, just as it would with the Claude API.

Parity is not total. Claude Platform on AWS has documented feature limitations, which are the exceptions, so the team should look there before building the engine around one particular new capability.